`client.with_options(max_retries=0)` is the starting point of a Python pattern that drops from Claude fast mode to standard speed. An `anthropic.RateLimitError` on a fast request removes `speed` and retries, while the same error on a non-fast request is re-raised. Connection errors and status codes of 500 or above are resent, up to `max_attempts=3` attempts. Other status errors below 500 are raised.

```python
client = anthropic.Anthropic()


def send_with_fallback(max_attempts=3, **params):
    try:
        return client.with_options(max_retries=0).messages.create(**params)
    except anthropic.RateLimitError:
        if params.get("speed") == "fast":
            del params["speed"]
            return send_with_fallback(**params)
        raise
    except (anthropic.APIStatusError, anthropic.APIConnectionError) as error:
        if isinstance(error, anthropic.APIStatusError) and error.status_code < 500:
            raise
        if max_attempts > 1:
            return send_with_fallback(max_attempts=max_attempts - 1, **params)
        raise
```